Someone assembling a gaming PC follows a troubleshooting assistant step by step. When the app condenses the chat, the exact error code from a minute ago gets paraphrased away, and the user waits with a screwdriver in hand.

Two variants of on-demand compaction, the Messages API feature in which Claude writes a summary of earlier messages at your application's request, address these complaints. Keep-tail compaction summarizes the older turns and keeps the last few word for word after the summary, so the error code survives. Background compaction runs the compaction request while the conversation continues on its full history, then swaps in the summary when it arrives.

Thinking blocks in the turns you keep can stay valid too. That holds only on models with preserved thinking, the feature governing reuse of earlier thinking blocks, and only under its stated conditions.